Developers who look for a switch to cache the input sent to a consulted model in Claude Managed Agents (beta) won't find one, and none is needed. The `advisor` setting, which gives a session's primary thread a model to consult for guidance, has no `caching` field. Nothing has to be configured, because prompt caching on the advisor's side happens automatically.